When a teammate on a Claude Team or Enterprise plan sends you a plugin (a bundle of skills, connectors and sub-agents), it does not start working by itself. You look it over first, giving it the same scrutiny as any plugin that Anthropic didn't build, and then you enable it yourself. From then on you use its skills exactly as you use those of your other installed plugins. To find it, open Customize, go to the Plugins tab and look under Shared with you, where it is labeled with the name of the person who owns it.